**Data handling for the message threads beta**

Message threads (Claude Messages API, beta header `message-threads-2026-08-12`) retain a conversation on the server between requests, and the feature is not ZDR eligible. Turning it on has no effect on the use of other features that are ZDR eligible. While a thread exists, the API holds it in memory, encrypted under a server-managed key. It is never written to durable storage, and it is deleted no more than 1 hour after its last use.